**New to agents. I'd like Claude to open supplier websites, read the listings and click around. What feature am I looking for?**

That is the browser use tool. It lets Claude navigate, read and interact with webpages, which matches your supplier task. One thing to plan for is that the browser is one you run yourself, so supplying it is part of your setup.

You will probably also come across the computer use tool, which has a different target: it controls desktop computer environments through the Claude Messages API. If the job stays on webpages, choose browser use. If it later grows to include operating a desktop, computer use is the tool built for that part.